**Q: How does claude-for-manufacturing treat a supplier minimum that's bigger than the quantity I need?**

It raises a flag, because that price does not buy that quantity. The plugin's supplier-bid contract holds the supplier's minimum order quantity in the `moq` field, and both skills that consume the bid check it. In the `supplier-quote-request` comparison, when `moq` is above a price break's quantity, the flag goes on that particular break. In `quote-build`, when `moq` exceeds the quantity being quoted, the flag goes on the outside-processing line of the quote. With the worked example's Example Finishing bid, which states `moq: 50`, a quote for fewer than 50 pieces would get the flag on its line.